**What other options did MCP look at before settling on URL-based client registration?**

SEP-991, the Model Context Protocol proposal created 2025-07-07, weighed four alternatives to OAuth Client ID Metadata Documents (HTTPS URLs as client IDs) and passed on each. Enhanced Dynamic Client Registration with software statements was more complex, needing JWKS (public key set) hosting and JWT signing. Mandatory pre-registration would give developers and users a poor experience in MCP's distributed ecosystem. Mutual TLS depends on trusting a client certificate authority, which is impractical in an open ecosystem. Keeping the status quo would leave server implementers with their existing pain points.